**No second terminal needed**

Amara, a hobbyist who built a weather tool server, has been planning to start it in one terminal window and find some chat program to open in another. The TypeScript client from the Model Context Protocol (MCP) tutorial "Build an MCP client" covers both jobs with one command, run after `npm run build`:

```bash
node build/index.js node ./weather/build/index.js
```

On launch, the client does three things in order. It starts the MCP server and connects to it. It lists the tools that the server makes available. It then opens an interactive chat session.

Inside that session, Amara enters queries, sees tool executions as lines such as `[Calling tool ... with args ...]`, and gets responses from Claude. The chat step requires `ANTHROPIC_API_KEY`; without the key, the client stops after listing the tools.